**Fable 5.1's margin over Opus and Sonnet: real or noise?**

A few points on a small benchmark looks like luck to me.

**Answer:** Both intervals sit above zero on the tasks that were scored. Anthropic measured DeepResearch Bench II on November 3, 2026, and compared settings task by task on the 44 tasks that every setting answered and the judge fully graded. Claude Fable 5.1 at `high` effort beat Claude Opus 5.5 at `medium` by 2.8 points, with a 95% interval of 1.4 to 4.3. Its margin over Claude Sonnet 5.5 at `high` was 5.2 points (4.0 to 6.5). The scope matters: over all 50 tasks, with refused or stopped attempts counted as 0, the margin over Sonnet 5.5 fell to 0.2 points (-5.5 to 5.9).